**`anthropic.BetaManagedAgentsEventAccumulator` (Go SDK, Claude Managed Agents)**

`BetaManagedAgentsEventAccumulator` is a beta Go SDK type that assembles live preview deltas, the partial pieces of an agent's message. Declare it with `var`, then pass every streamed event to `Accumulate`. When the event is an `event_delta`, `AgentMessageText(event.EventID)` returns the message text so far. The stream must be opened with `EventDeltas` listing `"agent.message"`.

```go
stream := client.Beta.Sessions.Events.StreamEvents(ctx, session.ID, anthropic.BetaSessionEventStreamParams{
    EventDeltas: []anthropic.BetaManagedAgentsDeltaType{"agent.message"},
})
defer stream.Close()

var acc anthropic.BetaManagedAgentsEventAccumulator
for stream.Next() {
    event := stream.Current()
    acc.Accumulate(event)
    if event.Type == "event_delta" {
        fmt.Println(acc.AgentMessageText(event.EventID))
    }
}
```